SDK maintainers in the Model Context Protocol (MCP) project should begin implementing a SEP, an MCP proposal, as soon as it is accepted. When implementation shows that the specification text is ambiguous, they should report the ambiguity to the SEP's author and sponsor while fixes can still be merged. Merging narrows as a release nears: clarifications within the frozen scope are allowed until hard freeze, 1 month before release, and only critical fixes after it.